During a live incident, a status report that fits on one screen must avoid speculation, so it draws only on what people in the channel said or what Claude has freshly read, and excludes any guess by Claude about cause or recovery time. Each numbered report holds a status line, a two-sentence TL;DR, impact at peak and now, changes since the last report, work in progress with owners, needs, the next update, a single chart and links. It is built from the prior report, later channel activity and findings, and a re-read of the key signal. Anthropic's claude-tag-oncall plugin produces it, on request or scheduled, through `incident-sitrep`.